Serving both stdio and Streamable HTTP from one MCP (Model Context Protocol) server written for TypeScript SDK v2 draws on several module paths. The server class `McpServer` and the HTTP handler builder `createMcpHandler` are imported from `@modelcontextprotocol/server`, while `serveStdio` sits under `@modelcontextprotocol/server/stdio`. For Express, `createMcpExpressApp` is taken from `@modelcontextprotocol/express` and `toNodeHandler` from `@modelcontextprotocol/node`. Schemas use Zod, loaded as a namespace:

```typescript
import * as z from "zod/v4";
```

These are the imports of the complete example in the SDK v2 guide of Anthropic's mcp-builder skill.